**Is there anything on Claude Academy that explains why I should bother learning to work with AI, before I get into techniques?**

Yes. The Claude Academy course "AI Fluency: Framework & Foundations" includes a lesson titled "Why do we need AI Fluency?". It is built around a video that explores two questions: what it really means to be "fluent" with AI, and why that fluency matters. The lesson page offers a summary and a transcript alongside the video, so you can also read the material. Along the way it introduces three ways people engage with AI, called Automation, Augmentation and Agency. The lesson lives at academy.claude.com/courses/ai-fluency-framework-foundations/why-do-we-need-ai-fluency.